Describe the input, supply the logic, start the loop: a Java program offering a search tool to Claude Opus 5.6 follows that order with the SDK's beta tool runner. The description is a class like `SearchDocuments` carrying `@JsonClassDescription` and `@JsonPropertyDescription`. The logic is `searchDocuments`, made with `BetaRunnableTool.of(SearchDocuments.class, input -> {...})` and returning `BetaToolResultBlockParam.Content`. The loop comes from `toolRunner`:

```java
AnthropicClient client = AnthropicOkHttpClient.fromEnv();

BetaToolRunner runner = client.beta()
    .messages()
    .toolRunner(MessageCreateParams.builder()
        .model(Model.CLAUDE_OPUS_5_6)
        .maxTokens(1024)
        .addUserMessage("Search for information about the climate of San Francisco")
        .addTool(searchDocuments)
        .build());
```